A junior developer at a tutoring company wrote a Python parser that takes the first piece of each Claude reply from Amazon Bedrock and shows it to students. After a teammate changed a setting so the model's working-out comes back too, students began seeing that working-out where the lesson should be.

The teammate had enabled extended thinking, the feature that lets Claude reason before it answers. With extended thinking enabled on Amazon Bedrock, a response contains two parts instead of one. The reasoning content part holds Claude's internal thinking process, and the text part holds the final response. A request such as "Write a short guide on recursion" returns the reasoning and then the final text.

The parser should select the text part for students and handle the reasoning content part separately. On Claude Opus 5 and Claude Sonnet 5, readable reasoning appears only when `display` is set to `summarized`.